`ToolUseBlock` is the object that the Anthropic Python SDK returns in the response content when Claude calls a tool. Its `id` starts with `toolu_`, its `caller` holds a value such as `DirectCaller(type='direct')`, its `input` contains the tool arguments, its `name` identifies the tool, and its `type` is `'tool_use'`. This printed example came from Claude Haiku 5.5 calling a mock `web_search` tool:

```
ToolUseBlock(id='toolu_01SpdeYBZfEhEMHUgC45MLau', caller=DirectCaller(type='direct'), input={'topic': 'Miami Grand Prix 2026 race winner'}, name='web_search', type='tool_use')
```